**The `check-session-health` job failure**

`check-session-health` is a job in the `issue-poller.yml` GitHub Actions workflow of the long-horizon coding agent demo (anthropics/riv2025-long-horizon-coding-agent-demo, now archived). According to the repository's LEARNINGS.md, it ran with direct IAM user credentials and had no `role-to-assume` setting. That IAM user held only `sts:AssumeRole` and `sts:TagSession`, so the job failed with:

```
AccessDenied: User ... is not authorized to perform: cloudwatch:GetMetricStatistics
```

Every other workflow job already assumed a role through `role-to-assume`; the health check job alone was missing that step.